**`client.beta.environments.work.stats`**

The Python SDK method `client.beta.environments.work.stats` reads queue stats for a self-hosted environment in Claude Managed Agents (beta). On the Claude API, call it from your own machine with `ANTHROPIC_API_KEY` set to your Claude API key, not the environment key that the worker uses. Set `environment_id` to the environment's ID:

```python
client = anthropic.Anthropic()

stats = client.beta.environments.work.stats(environment_id)
print(f"workers_polling={stats.workers_polling}")
```

A `workers_polling` value of at least 1 confirms that a worker is connected.